**Q: Auth for Claude token counting on Google Cloud, Google managed. Which key?**

The request uses a bearer token instead of a key header. Anthropic's curl example for the Token Count API (beta Messages API) on Google Cloud (Google managed) gets that token from the gcloud CLI's application default credentials and sends it in the `Authorization` header:

```bash
-H "Authorization: Bearer $(gcloud auth application-default print-access-token)"
```

The shell runs `gcloud auth application-default print-access-token` and inserts its output after the word `Bearer`. Keep the double quotes, because single quotes would stop the shell from running that command. Other platforms authenticate differently: the Microsoft Foundry example sends an `api-key` header, and the Amazon Bedrock and Claude Platform on AWS examples sign with `--aws-sigv4`. The Google Cloud (Anthropic managed) example uses the same bearer header as the Google managed one.